**Giving an AI application access to local resources**

An AI application that needs to reach local resources and tools, such as the files on a computer, can get that access in a secure and controlled way through a Model Context Protocol (MCP) server. This approach is not tied to a single product, because many clients support MCP. Someone who learns how local servers are connected in Claude Desktop can carry the same concepts over to other MCP-compatible clients.